# Worked example: one agenda item, from slide to resolution

This example follows a single hypothetical item through the board-minutes skill in the corporate-legal plugin of Anthropic's claude-for-legal repository. Suppose a user uploads an agenda and slides, and one slide asks the board to ratify an action and cites a valuation.

**Extraction.** The skill has Claude collect agenda items in order, proposed resolutions, referenced exhibits and expected votes. The word "ratify" marks a proposed resolution, because it is among the approval terms the skill lists with "approve," "authorize," "adopt" and "elect." The valuation counts as a referenced exhibit, as management presentations, financial reports and legal memos would.

**Drafting.** The item gets its own section on this template:

```
[AGENDA ITEM TITLE]

[Chair/presenter name] [presented / reported on / led a discussion of] [topic].

[Discussion summary — see drafting notes below]

[If resolution follows:]
Upon motion duly made and seconded, the following resolution was adopted [by unanimous vote / by a vote of N for, N against, N abstaining]:

RESOLVED, that [resolution text in house language from `~/.claude/plugins/config/claude-for-legal/corporate-legal/CLAUDE.md`].
```

The vote appears either as unanimous or as counts for, against and abstaining.

**Wording.** The skill treats resolution language as house style that is not interchangeable. If the user's seed minutes (the samples that serve as the template) say "BE IT RESOLVED," Claude is to write that exact phrase, not "RESOLVED, THAT" or "RESOLVED" alone.

**Exhibit letter.** Exhibits are numbered in the order they appear: Exhibit A, B, C. If a management presentation appeared earlier as Exhibit A and nothing came between, the valuation report becomes Exhibit B. Other common exhibits named by the skill are financial statements, legal opinions, waivers of notice and consents.